**Get Skill Version on Claude Platform on AWS**

Get Skill Version, an endpoint of the beta Skills API, retrieves one version of a skill. On Claude Platform on AWS, the call goes to a regional host, is signed with AWS SigV4 using AWS credentials, includes a session token in `x-amz-security-token`, and names a workspace in `anthropic-workspace-id`.

```bash
curl https://aws-external-anthropic.$AWS_REGION.api.aws/v1/skills/$SKILL_ID/versions/$VERSION \
    -H 'anthropic-version: 2026-10-21' \
    --aws-sigv4 "aws:amz:$AWS_REGION:aws-external-anthropic" \
    --user "$AWS_ACCESS_KEY_ID:$AWS_SECRET_ACCESS_KEY" \
    -H "x-amz-security-token: $AWS_SESSION_TOKEN" \
    -H "anthropic-workspace-id: $ANTHROPIC_AWS_WORKSPACE_ID"
```